**Which countdown suits a Claude Sonnet 5.5 session with mid-turn typing?**

Not one written by the harness. In interactive sessions that accept user input mid-turn, a self-built token or budget countdown after tool results can cause Claude Sonnet 5.5 to treat a real user message as prompt injection, so don't add it. A similar countdown exists that hasn't been seen to cause this misread: the one added by task budgets, which are in beta. If user messages are still doubted with a task budget in place, run the session again with the budget removed.